Sofia maintains a community forum with years of password-based accounts. After she adds a Claude login button, a longtime member uses it and arrives with the same email address as an existing profile. Her quick fix would be to merge any two accounts whose emails match.

Sign in with Claude, which is in beta, leaves this choice to her: the developer decides how to match and merge accounts. One rule limits the quick fix. She should treat an email address as verified only if Claude marks it as verified, so a matching address without that mark shouldn't be handled as a verified one. Claude acts as an OpenID Connect provider, giving her forum an ID unique to her app, and the forum can ask for the person's name and email address. How those values map to existing profiles is her logic to write.